A math department head has seen simplified worksheets that quietly drop half of what a standard asks for. She wants to know how a tiered lesson avoids that.

The `k12-lesson-differentiation` skill in Anthropic's anthropics/k12-teacher-skills repository has a rule, R2, that all components of the standard must appear across all tiers. To check it in math, the skill offers a Learning Commons Knowledge Graph call that it marks as optional and intended for the teacher plan:

```
find_learning_components_from_standard(caseIdentifierUUID)
```

Here `caseIdentifierUUID` is the identifier stored when the standard was resolved. Claude extracts up to 5 sub-skill descriptions from the result and uses them to verify R2, confirming that every component shows up in the below, at and above versions of the lesson.